**Q: "Connection" and "connector" in Claude Tag: same thing, two names?**

No. In Claude Tag, which is Claude working in your team's Slack, a connection belongs to Claude Tag and a connector belongs to you.

A connection is a tool connected on the Claude Tag admin page. It is Claude Tag's own sign-in, shared by the workspace or a channel, and every action through it is recorded under Claude Tag's name for audit and revocation.

A connector is a tool on your own claude.ai account. It is private to you and is used in your one-to-one direct messages with Claude Tag. Claude Tag can also offer to use it for a task you asked for in a channel or group DM, but only after you allow it.